**Onboarding brief: Claude Opus 5.6 for teams on the Go, C#, Java and PHP SDKs**

Claude Opus 5.6 (`claude-opus-5-6`) targets long-running agentic coding and knowledge work. Four request settings deserve attention before the first call.

**1. Effort.** This parameter determines how many tokens Claude spends. Opus 5.6 has all five levels (`low`, `medium`, `high`, `xhigh`, `max`), and since its adaptive thinking is permanently on, effort is the main control for how much it thinks and what a request costs. Claude Fable 5.2 works the same way but defaults to `high`; Opus 5.6 defaults to `medium`. Write `medium` into the request explicitly, then test other levels on real tasks. Drop to `low` where quality holds, and go higher where the improvement is worth paying for.

**2. Inherited effort values.** Don't trust them. The amount of thinking at a level differs from Claude Opus 5.5, and the default is one level lower than on Claude Opus 5 and earlier Opus models.

**3. The thinking field.** Code that ran an earlier model with thinking off may still send this:

```json
"thinking": {"type": "disabled"}
```

Opus 5.6 answers it with a 400 error at every effort level. Omit the field altogether. It is named `Thinking` in C# and Go.

**4. The output limit.** `max_tokens` appears as `MaxTokens` in C# and Go and as `maxTokens` in Java and PHP. Thinking counts against it whether or not the thinking content is returned, so leave room.

| Work on Opus 5.6 | Limit |
| --- | --- |
| Agentic coding | 128,000 (the model's maximum) |
| Other work at `xhigh` or `max` | Start at 64,000 |

Stream the response when using limits this large.